**My Claude Tag API call to change a Bundle's repositories came back 503. Do I just resend it?**

Not right away. In the Claude Tag API (beta, Claude Enterprise organizations only), a `503` on a request for a Claude Tag Bundle's repositories or plugins doesn't tell you whether the change was saved. Fetch the list again first and see what is actually stored. If the change is still missing and you still want it, retry with exponential backoff, waiting longer between each attempt. Put a cap on the number of attempts, because some causes of this particular `503` persist and more retries won't fix them.